`oauth-authorization-server` is the default well-known URI suffix defined in RFC 8414 Section 3.1, and the Model Context Protocol (MCP) uses it for authorization server metadata discovery, the step in which a client retrieves an authorization server's metadata document. The 2026-07-28 MCP specification does not define an application-specific suffix of its own. For an issuer at `https://auth.example.com`, the suffix produces this URL:

```
https://auth.example.com/.well-known/oauth-authorization-server
```